**I've seen two different key names in the video options for Zoom's Probe SDK, depending on which page I read. Which one should I trust?**

The reference and the `zoom/probesdk-web` sample prefer `rendererType`, while some Zoom Probe SDK docs use the key `type`. The Probe SDK validation notes in the partner-built Zoom plugin for Claude (repository anthropics/knowledge-work-plugins) record this mismatch as doc snippet drift, meaning that snippets in the documentation disagree with the reference and the sample. To deal with it, the notes recommend normalizing renderer options through a shared utility in your app. With that arrangement, the choice of key name lives in one place in your code.